Each `ThinkingBlock` in the Anthropic PHP SDK, the content block that holds Claude's reasoning, carries a `signature` property. The value is an opaque string. An application that passes thinking blocks back to the Claude API in a multi-turn conversation must preserve `$block->signature` verbatim, exactly as it was received.

```php
use Anthropic\Messages\ThinkingBlock;

foreach ($message->content as $block) {
    if ($block instanceof ThinkingBlock) {
        $signature = $block->signature; // keep verbatim
    }
}
```